A technical writer is drafting a help page for her team and needs to tell readers where an agent can learn why its network request was blocked.

The ISSUES.md of the openshell-policy project in Anthropic's claude-quickstarts repository covers this for NVIDIA OpenShell 0.1.2. OpenShell's logging docs describe a proxy that answers a denial with an HTTP error and a JSON body, but under the docker driver the project saw the connection simply refused. It asked OpenShell's maintainers for one of two fixes. The first was to send that documented structured answer. The second was to change the docs to say that, under the docker driver's transparent mode, a denial is a refused connection and the reason is available only from `policy.local`, at `/v1/denials`. Her page should therefore point readers to `/v1/denials` rather than promise a readable error body.